Birdwatchers upload photos to an identification app, which circles the bird using positions that Claude Sonnet 4.5 returns. A helper function multiplies those positions to fit the original photo. The developer sees a lower price per token for Claude Sonnet 5.6 and expects a simple saving.

The token count changes as well. Compared with Claude Sonnet 4.6, Claude Sonnet 4.5 or Claude Sonnet 4, the same text yields about 30 percent more tokens on Claude Sonnet 5.6. Anyone leaving those three models or Claude Haiku 4.5 should budget for more text tokens and more image tokens, and should update code that rescales image coordinates. The circle-drawing helper is exactly that kind of code.

To see real numbers, the developer compares token usage on a few whole requests, photo and text together. That comparison is a step for every starting model.